Walter is retired and manages his own savings. He would like to ask Claude questions about the stocks he holds, using a market data add-on, but one worry stops him: could a loosely worded question end with shares being bought or sold?

For the ORTEX plugin, the Claude marketplace listing speaks to this directly. It labels the plugin "Read-only" and states that ORTEX never places trades. That description is the listing's own claim about the plugin, which is made by ORTEX.

What the plugin does supply is information: ORTEX's proprietary stock and financial data inside Claude, including how heavily a stock is shorted, what it costs to borrow, prices and fundamentals. Going by the listing, Walter can use ORTEX to read those figures, and any trade he decides to make is something he has to place by other means.